**`list_tools()` in the Python MCP client tutorial**

`list_tools()` is the `Client` method that returns the tools of a Model Context Protocol (MCP) server. The Python chatbot in "Build an MCP client" awaits it right after connecting and turns each entry of `response.tools` into a dict with `name`, `description` and `input_schema` keys:

```python
response = await self.client.list_tools()
self.tools = [
    {"name": tool.name, "description": tool.description, "input_schema": tool.input_schema}
    for tool in response.tools
]
```

The listing happens once, at connection time. This client does not follow later changes to the server's tools.